`~/.claude/plugins/config/claude-for-legal/company-profile.md` is the shared company profile that the `/cold-start-interview` setup skill of the litigation-legal plugin looks for. The plugin lives in Anthropic's claude-for-legal GitHub repository. If the file exists, the skill instructs Claude to read it and confirm its contents in one line: "You're [name], [practice setting], at [company], [industry], operating in [jurisdictions]. Right? (Or say 'update' to change the shared profile.)" Once the user confirms, the company questions are skipped and the interview goes straight to the plugin-specific ones.